**Q: My beta session uses an S3 resource and the API calls succeed even when the sandbox fails. Where do mount problems show up?**

They show up as `session.error` events. In Anthropic's beta sessions API (`/anthropic/v1/sessions`), a session that has an `s3_mount` or `s3_object` resource uses these events to report a failed mount, a failed copy, or a `working_directory` that cannot be created. They can report other causes as well, so don't assume that every `session.error` event is one of those three.

The events matter because, in such a session, Send Events requests and Create Session requests with `initial_events` do not wait for the sandbox. A session's events are available here:

```
GET /anthropic/v1/sessions/{session_id}/events
GET /anthropic/v1/sessions/{session_id}/events/stream
```